**Q: Our timestamps lined up fine when I checked months ago, and now two systems are an hour apart. Am I right that daylight saving is a known culprit for this?**

Yes. The time-alignment reference of the `root-cause-capa` skill, in the Claude for Manufacturing plugin, names a one-hour daylight-saving offset as the classic version of timestamp misalignment between plant systems. It notes that the offset is invisible for exactly half the year, so a check made during that half would not reveal it.

The same reference explains that plant systems keep time differently: the historian often records UTC, while the MES (manufacturing execution system) usually records local plant time. The skill tells Claude to verify alignment before running any pattern check.